Lucía is planning tests for two Claude features at a language school: one labels a sentence's verb tense, and the other writes encouraging feedback on essays. She wants results within moments of each prompt change and asks which scoring approach to try first.

The Claude Cookbook recipe "Building evals" (March 3, 2024) calls code-based grading by far the best method when an eval can be designed to allow it. Code-based grading scores outputs with standard code such as string matching and regular expressions, and it is very fast and highly reliable. The tense labeler qualifies if Lucía asks for only the label and checks it by exact match.

There is a limit: many evaluations do not allow this style of grading. Her open-ended essay feedback needs one of the recipe's other two methods, human grading or model-based grading with a grader prompt for Claude.